Someone typed the settings file by hand from memory, and now the local server for a tax-season appointment agent refuses to start. The password lines are present, and the database username was left out as probably optional.

It is required. In the `.env` file of the self-hosted Claude Managed Agents Compose stack, `CMA_PG_USER` names the role for the stack's PostgreSQL database, and the stack doesn't start without it. `CMA_PG_PASSWORD` is the database password. In the Bash heredoc that creates `.env`, the two lines read:

```bash
CMA_PG_USER=cma_server
CMA_PG_PASSWORD=$(openssl rand -hex 32)
```

The role is the fixed text `cma_server`, while the password is generated by `openssl` as the file is written. The developer adds `CMA_PG_USER=cma_server` to the `.env` beside `docker-compose.yml` and runs `docker compose up --build -d` again.